Four instructions guide a Python SMS chatbot that must call a tool on each Claude API request. All communication happens by text message. Tools are called only when there is enough information to call them accurately. The customer lookup tool `get_customer_info` is off limits until the user gives a username. If the username is unknown, Claude asks for it. These rules form the system prompt paired with `tool_choice={"type": "any"}` on `claude-haiku-5-5` in the Claude Cookbook notebook "Tool choice", published May 15, 2024. That forced setting yields a 400 on Claude Opus 5.5, Claude Sonnet 5.5, and Claude Fable 5.1.